Part of the work of connecting a bucket for Enterprise Frontier Safeguards (EFS) happens in the company's cloud account, so the cloud team takes part. On the Claude Console side, the admin opens the Data retention page, picks **Organization** at the top, looks under **Storage destinations**, and follows **Connect storage**. A company that uses a customer-managed key also creates and registers that key.